**Thread review: a sales request handled with Claude Tag**

The thread under review took place in a public sales channel with a CRM connection, meaning the channel was linked to the team's CRM. A rep tagged `@Claude` and asked it to pull a customer's account before a call.

**Going from talk to work.** This is a fitting use of a connection. The same pattern lets Claude run a warehouse query, draft a support ticket reply, or open a pull request for an agreed fix, provided the right tool is connected to the channel.

**Context.** The rep pasted in an older discussion from the same channel. That was unnecessary, since Claude sees the channel's full history, including messages from before it was added. The rep also mentioned notes that a colleague kept in a direct message (DM). Claude could not use those, because other people's DMs and private channels are unreadable from the channel.

**Access.** The rep assumed the lookup ran under her own name. It did not. In a team connection Claude acts as itself through its own account, so the team can tell who did what. Claude would have acted under her name, and for her alone, only in a personal connector from her own Claude account.

**Verification.** This step was skipped. The rep should have opened the account in the CRM and compared it with Claude's post, checking that the version was current, that nothing was left out, and that Claude stated where each figure came from. Any discrepancy should be raised in the thread so that Claude corrects itself.